An energy company's bucket already works with the Claude workspace for its field-report summarizer. A developer creates a second workspace for a procurement tool, tries to link a bucket to it, and gets a 400 with `error.details.error_code` set to `grant_required`.

Approval has a scope. For customer-owned storage with Enterprise Frontier Safeguards (beta), Anthropic can approve a whole organization or only chosen workspaces. On the Admin API attach request, `grant_required` means the approval doesn't cover this workspace, and the message says the workspace isn't approved to use External Storage. The request changes nothing, so there is nothing to undo. She asks her Anthropic account team to have the workspace approved and then resends.

Registering or activating a bucket can return the same code. Those steps involve no workspace, so there the message concerns the organization's approval.